**Re-uploading the same survey for every question**

A market research tool lets analysts ask follow-up questions about a survey dataset. Each question lands in a blank workspace, so the developer re-attaches the data and has Claude redo the cleanup every time.

Claude's code execution tool starts each request in a new container unless told otherwise. Whenever Claude runs code, the response has a top-level `container` object holding the container's `id` and an `expires_at` timestamp. Sending that ID in the top-level `container` request parameter continues in the same container, where earlier files remain. In the Python SDK, with `first` as the earlier response:

```python
second = client.messages.create(
    model="claude-opus-5-6",
    max_tokens=4096,
    container=first.container.id,
    messages=[{"role": "user", "content": "Run code to break /tmp/clean.csv down by region"}],
    tools=[{"type": "code_execution_20250825", "name": "code_execution"}],
)
```

Referencing an expired container returns an error. Resending the request without `container` provides a new one.